**Decision guide: which format does the marketing-monday brief take?**

In Anthropic's Small Business plugin, the marketing-monday skill delivers its weekly growth brief as one page in chat, with the three actions last. Claude is told to offer once to save it as a file or post it to Slack and then stop asking.

The brief is also delivered in the owner's stored format. Claude checks `Output preference` in the `## Business context` block, following the shared style rule in `shared/artifact-style.md`. A markdown file is never the default.

**If the preference is the visual artifact (the default):** render a one-page HTML brief in the house style. It holds growth stat tiles for the headline numbers, a sentiment-themes panel with verbatim quotes, a competitor-changes list that is dated and labeled observed vs. inferred, and a three-actions panel at the end. The chat summary stays, because the artifact is additive and never the only copy.

**If the preference is docx or md:** deliver the same content as a DOCX or markdown file.

**If the preference is notion:** create a Notion page through the connector, at a named destination, never overwriting.

**If the preference is canva:** create a Canva Doc through the Canva connector. Each run gets a new design named with the date, and tables become lists.

**If Notion or Canva is preferred but not connected:** fall back to the visual artifact and tell the owner that the missing connection is the reason.

**If the preference is "Best for skill":** use the visual artifact. The skill's reasoning is that a weekly brief is scanned, not filed.